Per-product metric objects in the Claude Enterprise Analytics API group the metrics for one product, such as the Office Agent or Cowork metrics on a user-activity record. They are present on every record. An organization with no usage of a product sees zero counts, not a `null` object. Chat and Cowork unified, which brings Cowork's features into claude.ai chat, is the exception: on deployments that do not offer it, its fields are left out of the response.